**Decision guide: which compliance activity shows what entered or left a Claude Security scan project?**

A Claude Security scan project contains both repositories and knowledge documents, and the Claude Compliance API feed (`GET /v1/compliance/activities`) reports them under separate activity types with separate identifiers. In these records a repository is called an asset.

| Question | Activity type | Identifier of the item |
|---|---|---|
| Which repository joined the project? | `claude_security_scan_project_asset_added` | `asset_id`, e.g. "asst_..." |
| Which repository left the project? | `claude_security_scan_project_asset_removed` | `asset_id` |
| Which knowledge document was created? | `claude_security_knowledge_document_created` | `memory_id`, e.g. "mem_..." |

Choose the first type to follow additions. Its object, `ClaudeSecurityScanProjectAssetAdded`, gives the `actor`, the repository's `asset_id`, the receiving project in `scan_project_id` (e.g. "spj_...") and a `workspace_id`.

Choose the second to follow removals. `ClaudeSecurityScanProjectAssetRemoved` has the same four fields, and here `scan_project_id` is the project that the repository was taken out of.

Choose the third when the new item is a document and not a repository. `ClaudeSecurityKnowledgeDocumentCreated` has `memory_id` in place of `asset_id`, alongside `actor`, `scan_project_id` and `workspace_id`, the workspace of the scan project (e.g. "wrkspc_...").

All three records may include `access_via`, and so may the updated, deleted and version-restored activities for knowledge documents. The field is optional and nullable. A parser has six values to accept: "owner", "member", "organization_share", "organization_admin", "organization_capability" and "unspecified".